An Anthropic Human Review error on saving a workspace with an Enterprise Frontier Safeguards (beta) bucket on Amazon S3 is fixed according to its cause. If your organization lacks approval to turn the review off, have an Organization Admin accept the terms, and ask your Anthropic account team if they aren't offered. If organization policy requires Anthropic Human Review, ask an admin to change it; under that policy the **Enterprise Frontier Safeguards** card might show **Ineligible**. If neither applies, reload the page and save again.